Seeing unredacted content in a collector fed by Claude Desktop on 3P (third-party deployments) means choosing categories. A tool's input, like a web search query, needs `toolDetails`; its output, like page text, needs `toolContent`. Request and response bodies need `rawApiBodies`, and Claude's responses come with `assistantResponses`. Selecting `userPrompts` exports users' typed text together with Claude's responses. Text typed in a rating is outside this choice and always goes out. The categories are listed in `otlpContentCapture`, shown as "Content capture" and available from version 1.15962.0.

```json
{"otlpContentCapture": ["toolDetails", "toolContent"]}
```